# Code review: adding a Claude Code plugin to a repository

The pull request adds these files, plus one settings entry for a second plugin that comes from the `acme-plugins` marketplace:

```text
.claude/plugins/db-tools/
  .claude-plugin/plugin.json
  server.mcpb
```

```json
{ "enabledPlugins": { "linter@acme-plugins": true } }
```

**Location of `db-tools`.** Claude Code does not look in a project's `.claude/plugins/`. A repository shares a plugin either by holding it under `.claude/skills/` or by listing it under `enabledPlugins` in `.claude/settings.json`. Please move the folder to `.claude/skills/db-tools/`.

**`server.mcpb`.** This file is an MCP bundle. When a project-scope plugin (one checked into the repository) declares an MCP server as a `.mcpb` or `.dxt` bundle, or from a file outside the plugin directory, Claude Code skips that server. Declare it inline, or in a `.mcp.json` inside `db-tools/`. Teammates will then approve it server by server, as they would for a project `.mcp.json`.

**The background monitor.** The description says `db-tools` includes one. Background monitors in a project-scope plugin don't load, so nobody who clones the repository will get it.

**"It worked on my machine."** You tested from `~/.claude/skills/db-tools/`. A plugin under your own `~/.claude/skills/` is exempt from both the workspace trust check and these component limits, so that test didn't exercise the repository rules.

**The `linter` key.** `linter` is the `name` in that plugin's manifest, but its entry in `marketplace.json` is called `acme-lint`. Settings need the entry name, which is also what `claude plugin list` prints and what the cache directory is named after. The manifest name only namespaces components and decides name conflicts. Change the key to `acme-lint@acme-plugins`.